Asking an agent to push a release tag or to clean up by deleting its branch won't work on a self-hosted Claude Managed Agents server. Neither will reaching a repository over SSH or using Git LFS. These are the Git features that self-hosted Claude Managed Agents doesn't offer to agents, so check each repository against the Git settings and limits when deciding what an agent should do with it.